A refused removal of a Claude Tag channel in Terraform (beta API, Claude Enterprise only) comes in two forms, each with its own fix:

- **Error code `slack_channel_enabled`:** Claude is on in the channel. Apply `enabled = false`, then remove it.
- **A `400` carrying no code:** the channel has a setting that stops the API from removing it. Switching Claude off changes nothing here. Stop managing the channel in Terraform and have an organization owner remove it in claude.ai.